The `zoom_events_speakers` scopes are four Zoom classic OAuth scopes for event speakers, listed in the Zoom plugin's classic scopes reference in Anthropic's knowledge-work-plugins repository. `zoom_events_speakers:read` and `zoom_events_speakers:read:admin` ("View event speaker information") cover List speakers and Get a speaker. `zoom_events_speakers:write` and `zoom_events_speakers:write:admin` ("Manage event speaker information") cover Create a speaker, Update a speaker and Delete a speaker.